`context_management` on the Claude Messages API (`/v1/messages`) is the parameter behind context editing. The edits it performs, tool use clearing and thinking clearing, are applied in real time. Its eligibility is split between the two data arrangements: context editing qualifies for zero data retention (ZDR), under both Legacy ZDR and Enterprise Frontier Safeguards (EFS ZDR, in beta), but it does not qualify for HIPAA readiness. A HIPAA-enabled organization therefore must not send protected health information (PHI) through it.